**Why an unsigned schema can accept a negative number in Rust**

A negative number can pass into a signed field even though its schema is unsigned, provided the type has no other limits. An `i32` field annotated as follows is an example:

```rust
#[schemars(with = "u32")]
```

The cause is a performance improvement to the helpers in the Anthropic SDK for Rust, shipped in version 0.2.0 on 2026-12-16, which parses a structured output a single time when its type has no limits.